**Lookup table: string literals to review before setting the model to `claude-opus-5-6`**

Several migration problems on Claude Platform trace back to a single literal in the request. Find the row that matches the model in use today.

| Current model | Literal | On Claude Opus 5.6 |
|---|---|---|
| Claude Opus 4.1 | `text_editor_20250124` | Not accepted |
| Claude Opus 4.1 | `code_execution_20250522` | Upgrade suggested |
| Claude Opus 5.5 or Claude Sonnet 5.5 on Amazon Bedrock | `computer_20251124` | 400 error |
| Claude Opus 4.6 | `speed: "fast"` | Premium billing where fast mode exists |
| Claude Opus 5.5, 5, 4.8, 4.7, 4.6, Claude Sonnet 5.5, 5 | `output-300k-2026-03-24` | No extended batch output |

**Text editor tool.** Declare `{"type": "text_editor_20250728", "name": "str_replace_based_edit_tool"}` in place of the entry named `str_replace_editor`, and strip out code that uses `undo_edit`. No other version works on Claude Opus 5.6.

**Code execution tool.** Consider moving to `code_execution_20260521`.

**Computer use.** Declare the `computer_toolset_20260801` toolset, drop the beta header of the earlier version, and update the agent loop.

**Fast mode.** Claude Opus 4.6 can take `speed: "fast"` while running at standard speed, which hides the setting. Delete `speed` to remain at standard speed on Claude Opus 5.6. If fast mode isn't available for the request, the setting returns an error.

**Batch output.** This beta header lifts the `max_tokens` cap to 300,000 on the listed models, while Claude Opus 5.6 stops at 128,000. A workload that needs longer output in a single turn belongs on its current model.